# Reading a Startup File Top to Bottom: Console Tracing for Claude Calls in TypeScript

The file below is a small traced program for the Anthropic TypeScript SDK. It uses OpenTelemetry, where a span is the record of one operation and a tracer provider is the object that hands spans to processors and exporters.

```typescript
import Anthropic from "@anthropic-ai/sdk";
import { context, trace } from "@opentelemetry/api";
import { AsyncLocalStorageContextManager } from "@opentelemetry/context-async-hooks";
import {
  ConsoleSpanExporter,
  SimpleSpanProcessor,
  TracerProvider,
} from "@opentelemetry/sdk-trace";

const provider = new TracerProvider({
  spanProcessors: [new SimpleSpanProcessor({ exporter: new ConsoleSpanExporter() })],
});
trace.setGlobalTracerProvider(provider);
context.setGlobalContextManager(new AsyncLocalStorageContextManager());

const client = new Anthropic();
const message = await client.messages.create({
  model: "claude-opus-5-6",
  max_tokens: 1024,
  messages: [{ role: "user", content: "Hello, Claude" }],
});
```

**First, the provider is built.** Three classes from `@opentelemetry/sdk-trace` sit inside one another. A `ConsoleSpanExporter` is passed as `exporter` to a `SimpleSpanProcessor`, and that processor goes into the `spanProcessors` array of `TracerProvider`. After registration, every span is printed to the console.

**Second, it is registered.** The line `trace.setGlobalTracerProvider(provider)` appears above `client.messages.create` on purpose. Registration has to happen before the earliest SDK call that you want traced.

**Third, a context manager is installed.** `AsyncLocalStorageContextManager` comes from a different package, `@opentelemetry/context-async-hooks`. This program opens no spans of its own yet, but once it does, the context manager is what allows the SDK's spans to nest beneath them.

**Last, the client is created with no arguments.** Because the provider is global, `new Anthropic()` needs no `openTelemetry` option, and the request to `claude-opus-5-6` is traced.

One piece is left out of this listing. `TracerProvider` registers no propagator, so a complete setup also calls `propagation.setGlobalPropagator`, which gives the SDK what it uses to send the `traceparent` and `baggage` headers.